**Changing an existing spend limit**

To raise or lower a spend limit already configured through the Claude API, send the new amount with the same scope and the same period. Suppose a Claude Enterprise member has a monthly cap of `"50000"` ($500.00 in USD) and should now have `"80000"` ($800.00). Repeating the request for that member and `"monthly"` with the new amount replaces the old value in place. This works because the beta Set Spend Limit method, `POST /v1/organizations/spend_limits`, is an upsert keyed on (scope, period).